**Q: I assume that once I fix a parameter under the bio-research plugin's approach, I'm committed to it until the project ends. Is that how it works?**

That's mistaken. The Parameter Fixation Strategy skill in Anthropic's bio-research plugin lists "Not Forever" among its key principles: parameters, the choices that define a project, can be unfixed mid-project when you are stuck.

A related principle, "Flexibility = Resilience," holds that floating parameters, the ones left free to change, provide pivot options. The skill still values constraints. Its historical lesson is that the best technologies emerged from working within constraints, and it cites Illumina as the example.